**To be thorough, shouldn't I read all 600 cases in my Claude eval one by one?**

Don't try. Reading end to end suits the harness and the grader, because they're code. A case set of hundreds of items needs a different method, in three tiers:

1. **Programmatic checks** over the full set, using a short script.
2. **A close read of a stratified sample** of twenty to fifty cases.
3. **A per-case LLM auditor**, meaning one isolated model call per case, for sets beyond a few hundred items.

With 600 cases, all three tiers apply. The script covers every row, the sample gets careful attention, and the auditor gives each case a structured verdict. Tier 3 costs roughly one cheap-model call per case, so agree on the spend before running it.